"Why does the newest row say Monday when today is Wednesday?" asks the manager of a regional airline's workplace-tools team, looking at a Claude adoption panel at 10:00 UTC. The developer suspects a time zone bug.

The panel is behaving normally. It reads the engagement and adoption endpoints of the Claude Enterprise Analytics API (user activity, summaries, projects, skills and connectors), and each of these returns a per-day snapshot for the requested date. A day's snapshot typically becomes available by about 13:00–13:30 UTC on the following day, a 1-day lag. Before that point, the latest available day is usually 2 days before the current UTC date, so Monday is expected on Wednesday morning, and Tuesday should appear in the early afternoon UTC. On days when an upstream data pipeline runs late, it arrives later still. Labeling the panel with the date it displays prevents the confusion.